Matching a callback URL on one fixed port, or ignoring the port only for `127.0.0.1`, isn't enough for a remote MCP server whose users sign in with OAuth from Claude Code. Both `127.0.0.1` and `localhost` must be matched without regard to port. The requirement comes from Claude Code's loopback redirect, and developers familiar with MCP authorization should check the `localhost` case in particular when they configure callback URLs.